# Troubleshooting: Claude Code on Microsoft Foundry switches to an older model

**Symptom.** While you use Claude Code through Microsoft Foundry, a message appears that begins `Switched to <fallback> because <model> is not available`. The same underlying problem can instead make the request fail.

**Cause.** The model versions are not pinned. An alias is a short name such as `sonnet` or `opus`, and without pinning it resolves to a default built into Claude Code for Microsoft Foundry. That default can trail the newest release, and your account may not have it yet. If your resource holds no deployment for the default model, Claude Code either falls back to an older model, which produces the message above, or the request fails.

**Fix.** Pin a specific model version for every deployment by setting the matching variable, such as `ANTHROPIC_DEFAULT_OPUS_MODEL` or `ANTHROPIC_DEFAULT_SONNET_MODEL`, to the deployment's name. On the Azure side, pick an explicit model version when you create each deployment, and avoid the "auto-update to latest" option.

**Related behavior that is expected.** Claude Code runs background tasks, session title generation for example, on its small/fast model, which is normally Haiku-class. Microsoft Foundry is an exception: there the small/fast model defaults to your primary model, since some accounts have no Haiku deployment. If yours has one and you want background work on it, name it:

```bash
export ANTHROPIC_DEFAULT_HAIKU_MODEL='claude-haiku-4-5'
```

The value must be a Haiku deployment that is available in your account. The name above assumes that the deployment is named after its model ID.